**If I schedule a morning briefing in Cowork, I assume my laptop has to stay open overnight for it to run?**

That assumption doesn't hold by default. Scheduled briefings in Cowork run remotely unless set otherwise: they use remote sessions, which execute on Anthropic's servers. Your briefing is therefore ready even while your laptop is closed, and it follows you across desktop, web and mobile. One condition applies: the availability of remote sessions depends on your Claude plan, so confirm that yours includes them before relying on a briefing that runs while your computer is shut.